**Q: Half my team uses Claude Code and half uses Claude Desktop. Do I need to hand out different connection details for our Google Cloud setup?**

One set of details serves both groups. To connect to Claude on Google Cloud (Google managed), Claude Code and Claude Desktop each ask for an identical pair of values: the ID of your Google Cloud project and a region, for example `global`. This comes last in the setup, so the project should already be prepared and each person's own account should already have access before they enter those values.